A logistics company is connecting Claude to a shipment-tracking MCP server on its private network. The engineer has the `mcp-proxy` image and is hunting for a separate installer that prepares the tunnel's certificates and token.

No second image is needed. MCP tunnels on Claude Platform, which are in research preview, include a setup component that ships inside the `mcp-proxy` image as a binary named `setup`. How it gets run depends on the deployment. With Docker Compose, the engineer invokes it by hand using the pattern `docker compose run --rm setup <subcommand>`, where the subcommand is `init` or `renew-cert`:

```bash
docker compose run --rm setup renew-cert --output dir:/path
```

On Kubernetes with Helm, the engineer can rely on the chart's hooks and CronJobs to run the same binary.